**Q: We've had panels where both interviewers asked the same thing. My understanding is that the job-post-builder example divides panelists by competency to avoid that. Have I got it right?**

Yes. In the worked example for job-post-builder, a skill in Anthropic's Small Business plugin, Stage 3 of a made-up Senior Product Manager hire is a panel of two senior PMs, and the work is split between them. Panelist A owns product judgment, meaning how the candidate makes tradeoffs. Panelist B owns cross-functional collaboration, meaning how the candidate works with engineering and design. Questions are pre-assigned so the candidate isn't asked the same thing twice.